**Our "Video SDK" integration creates a meeting through `/v2/meetings` and hands users a `join_url`. I suspect this isn't really the Video SDK at all. Am I right?**

Your suspicion matches the wrong-path detector in the Video SDK runbook of the partner-built Zoom plugin, in Anthropic's `knowledge-work-plugins` repository. It lists both of your signs. An implementation that uses `join_url`, or that asks for a `meetingNumber`, is not in the Zoom Video SDK flow. An implementation that creates resources via `/v2/meetings` for its join flow is on the REST/Meeting path. The detector exists to tell the Video SDK apart from REST and Meeting SDK work, and your integration lands on the latter side.